The README for Claude for Law School Clinics, a plugin in Anthropic's anthropics/claude-for-legal repository, singles out immigration, criminal defense, domestic violence and some family and civil rights matters as practice areas involving heightened confidentiality that require additional safeguards. Before real client use, a clinic should confirm whether any of its practice areas fall in this group and decide whether the plugin is appropriate for those case types at all.